**`*.example.com` and other forms that web tool lists refuse**

`*.example.com` is not a valid item in `allowed_domains` or `blocked_domains` for Claude Managed Agents (beta header `managed-agents-2026-04-01`). A plain listed domain already covers its subdomains. The wildcard is one of four rejected decorations on a hostname:

- a wildcard: `*.example.com`
- a scheme: `https://example.com`
- a port: `example.com:443`
- a path on a `web_fetch` domain: `example.com/*`

In each case the accepted value is `example.com`. The path rule is specific to `web_fetch`, since a `web_search` domain can carry a path suffix.